**Does the Compliance API's Security posture response include a list of the controls it skipped?**

No. The response has an entry for most of an organization's controls, and it leaves out some that the Security posture page counts without naming them. As a result, both your passed number and your total can be lower than the page's. Never score an absent control as Passed.

The one check available is partial. Store the control `id` values from each of the organization's responses and compare them with the newest set. That reveals a control that an earlier response listed and the current one omits. A control that has never appeared in any response stays invisible to this comparison, so an empty difference does not prove that the list is complete.